*The agent kicked off a few scripts and went quiet. Is it stuck? Claude Managed Agents, async tools enabled.*

Most likely it's waiting, which is normal in this beta (header `managed-agents-2026-04-01`) after a response that only starts scripts or uses no tool. It resumes when:

- a script gives output or ends
- you send a message
- a message arrives from inside the session: a subagent's reply, a follow-up from the primary thread, or the notice that a workflow run ended

A call becoming an MCP Task can end the wait as well.

Two cases skip the wait entirely. If a script fails to start, or a response that starts scripts is cut off, the agent continues immediately.